**With Resumable Messages enabled, can every Claude request pause wherever it happens to be? Mine use strict tools.**

Not every request can, and yours are in the restricted group. Under Resumable Messages (beta, header `resumption-2026-10-08`), these requests can pause only directly after a server tool call or result:

- requests to a model that can't continue an incomplete block
- requests with a strict tool
- requests with an output format
- some requests with `stop_sequences`

Your code should therefore handle stops that carry no resumption token, the value that continues a turn. At `max_tokens`, `server_timeout`, or `pause_turn`, a tokenless stop shows up as a `resumption` field of type `unavailable` in `stop_details`.